**Sending, listing and streaming session events in Python**

One path, `/v1/sessions/{session_id}/events`, serves two purposes for a Managed Agents session in the Anthropic Python SDK (beta). A POST delivers events to the session and produces `BetaManagedAgentsSendSessionEvents`; this is `client.beta.sessions.events.send`. A GET reads events as `SyncPageCursor[BetaManagedAgentsSessionEvent]`; this is `client.beta.sessions.events.list`. To receive the events as a stream, typed `BetaManagedAgentsStreamSessionEvents`, the request is a GET with `/stream` appended to the path, made by `client.beta.sessions.events.stream`.

```python
# client: Anthropic Python SDK client; *_params: request parameters
events = client.beta.sessions.events.stream(session_id, **stream_params)
sent = client.beta.sessions.events.send(session_id, **send_params)
```